`/setup` and `/status` are two commands in the Adspirer Marketing Analytics plugin for Claude. `/setup` connects ad platforms, Google Analytics 4 (GA4), Search Console and Tag Manager to Adspirer Marketing Analytics, lets the user choose what to report on, and gives a first read-only look. `/status` shows which ad accounts, GA4 properties, Search Console sites and Tag Manager containers are connected, and how much of the plan's usage is left.

```
/setup
/status
```